**`ssh.log` in Claude Desktop**

`ssh.log` is Claude Desktop's record of its SSH connections. To get it, open **Help > Troubleshooting** and choose the item for your system:

- macOS: **Show Logs in Finder**
- Windows: **Show Logs in File Explorer**
- Linux: **Show Logs in File Manager**

Desktop then saves its logs as a zip file in your Downloads folder. Look through the files before you send them to anyone, since they can include names and other details from your environment.